Recent momentum, volume trends and daily open, high, low, close and volume (OHLCV) figures give the short-term price picture in an equity research snapshot from the LSEG Financial Analytics Plugin. The `/research-equity` command gathers them in its fifth step, "Recent Price Action Detail". It asks for daily data over three months by setting `interval: "P1D"` and `tenor: "3M"` in a call to the tool `tscc_historical_pricing_summaries`.